When bad parts may already have reached a customer, Anthropic's Claude for Manufacturing plugin drafts the customer notification unprompted, timed against the contractual clock. That draft is part of a wider nonconformance write-up in which the broken requirement is cited to document and page, the count of suspect parts comes with visible reasoning, and every part is accounted for over all five locations, with unchecked ones never shown as clear. Prior nonconformance reports are searched for recurrence and for whether the previous fix lasted. Saying "we found bad parts" or "raise an NCR" triggers the skill, `ncr-writeup`.